`client.messages.create` serves as the test call for a file-based Workload Identity Federation setup on Idira Secure Workload Access (SWA), where spiffe-helper writes the JWT-SVID identity token to a file. Run it with the Anthropic Python SDK in the place where the workload runs:

```python
client = anthropic.Anthropic()
message = client.messages.create(
    model="claude-opus-5-6",
    max_tokens=1024,
    messages=[{"role": "user", "content": "Hello, Claude"}],
)
```

Two results together mark success. Claude sends a reply, and the Claude Console's **Authentication events** tab lists a successful token exchange.